**Which credential does the Python client use inside a webhook handler?**

*First time wiring up a self-hosted worker for Claude Managed Agents. I've got a key for the environment and a signing key for webhooks, and I can't tell which one goes into the Anthropic client constructor.*

The environment key goes there. Read it from `ANTHROPIC_ENVIRONMENT_KEY` and pass it to the async client as `auth_token`:

```python
import os
import anthropic

environment_key = os.environ["ANTHROPIC_ENVIRONMENT_KEY"]
client = anthropic.AsyncAnthropic(auth_token=environment_key)
```

That is how Anthropic's sample Python webhook handler authenticates. The webhook signing key, exported as `ANTHROPIC_WEBHOOK_SIGNING_KEY`, has a separate purpose: the handler uses it to verify incoming payloads. Keep the `environment_key` variable in scope, because the poller and `handle_item()` calls take it too. Managed Agents is in beta.